**Our router sends easy jobs to Claude Haiku 5.5 and some others to Claude Opus 5. Do I need two different configs to skip thinking on them?**

One `thinking` config covers both. On the Messages API, Claude Haiku 5.5 (`claude-haiku-5-5`) and Claude Opus 5 (`claude-opus-5`) each accept `"disabled"` as the thinking type. With the Python SDK, pass this on either route:

```python
thinking={"type": "disabled"}
```

They share an effort condition as well: both models turn thinking off only when effort is `high` or lower, so check that neither route sets effort above `high`. Don't assume the value carries over to every model you might add to the router. Claude Sonnet 5.5, for one, uses `"between_tools"`.